Amara, a freelance developer, has been attending Model Context Protocol (MCP) working group meetings and commenting on pull requests for a while. She now has two questions: how can she take on more responsibility, and who has the authority to make which decisions?

The MCP project answers them in two different documents. The Contributor Ladder is the guide for anyone who wants a bigger role. Governance covers who decides what.

For her first question, Amara starts with the Member role on the Contributor Ladder, which lists the requirements and who sponsors a new member. Membership of the `modelcontextprotocol` GitHub organization comes from being active on issues or in working groups and interest groups, and only members can open pull requests on the specification repository. For her second question, she reads Governance.